After inviting Claude to a new Slack channel, a QA lead named Oskar hesitates. He wants help with bug tickets eventually, but he can't tell whether Claude can reach the issue tracker from this channel, and he assumes nothing will work until someone wires it up.

He can ask Claude Tag directly, in the channel:

```text
@Claude what can you access from this channel?
```

The reply shows what Claude can reach from there. If something his work needs is missing, such as the issue tracker or GitHub, an admin can add that connection to the channel.

Oskar doesn't have to wait to get started. Prompts for scratch questions, digests of channels he doesn't follow, a weekly status digest, and handing a thread to a teammate require no connection.